**Does the API say which edit it saw?**

Beyond reporting that reasoning was dropped, the Claude API also labels the kind of change that caused it. The self-test of `drop_block_probe.py`, a Python probe for preserved thinking (the binding of `thinking` blocks to prior history on models like Claude Haiku 5.5), offers a known case: it modifies the first user message and resends the block. For that request on the Claude API, the diagnosis header should read `pattern=first_message_rewritten`.